**Running and idle: what ends a run in each state**

Running and idle are the two states from which a workflow run, the execution of an agent's program in Claude Managed Agents (beta), can end. A running run ends for one of five reasons: its workflow completes, the agent stops it, it fails, its lifetime passes, or the session is archived. An idle run, meaning a paused one, can end with no resume in between. A stop by the agent and an archive of the session are two examples.